**Pick up where you left off in Claude for Government Web** is a banner that may appear on Claude Desktop's home screen. Its **Start import** button takes you to the **Import & export** page in **Settings**, where you import your data from the web app. If you click **Skip for now** or close the banner, it can come back a few days later, until you run the import or have skipped it a few times. Claude Desktop versions earlier than 2.16120.0 hide the banner permanently after one skip.